**Q: I want a Monday alert when a Claude Enterprise member's spend triples compared with the week before. What are the steps and the traps?**

Pull two weeks of per-member daily rows from the Usage and Cost Analytics API cost endpoint, using `time_bucket_width="1d"` and `group_by=["actor"]`. Group them by `group.actor.user_id`, then sum each member's most recent 7 days and prior 7 days. Flag anyone whose recent week exceeds the prior week by your chosen multiple, three in your case. For flagged members, adjust the cap with the Spend Limits API's `POST /v1/organizations/spend_limits`, or contact them.

The trap is freshness. Cost for recent days can still change, and the last day might be partial. To leave that day out, set both `starting_at` and `ending_at` 1 day earlier.